The terminal where a greeting-card generator's developer tests prompts has her API key loaded. She needs twenty minutes of organization housekeeping and would rather not disturb that setup.

The admin sign-in commands for the `ant` CLI alter environment variables: they unset `ANTHROPIC_API_KEY` and export an `org:admin` token as `ANTHROPIC_AUTH_TOKEN`. She should therefore run them in a shell kept for administering her Claude Console organization. The `unset` and `export` effects reach only that shell, so the variables in her testing terminal stay as they were.

Closing the admin shell reverses both changes. To go on using it, she clears the token and sets `ANTHROPIC_API_KEY` again if she uses it:

```bash
unset ANTHROPIC_AUTH_TOKEN
```

The active profile is a separate matter. The sign-in makes `admin` active for other shells too, so she still has to switch back to her earlier profile.